A workspace that already exists in an Anthropic organization doesn't have to be recreated to be managed as code. Knowing its workspace ID is enough to import it into the `anthropic_beta_workspace` resource of the Anthropic Terraform provider, which is in public beta:

```shell
terraform import anthropic_beta_workspace.example_beta_workspace '<workspace_id>'
```

Before Terraform 1.7, this same command is the second step in moving a workspace over from `anthropic_workspace`, run after `terraform state rm` on the old address.